A logistics team runs a Model Context Protocol (MCP) server whose inventory tool takes a warehouse code. Their load balancer should route each call by warehouse, but the code is buried in the JSON arguments, so Amara wrote a proxy that digs it out.

MCP revision 2026-07-28 offers a cleaner route on the Streamable HTTP transport. A server MAY designate specific tool parameters to be mirrored into HTTP headers by adding the `x-mcp-header` extension property to the parameter's schema inside the tool's `inputSchema`. The property's value is the name portion of the header `Mcp-Param-{name}`.

```json
"warehouse": {
  "type": "string",
  "x-mcp-header": "Warehouse"
}
```

With this annotation, conforming Streamable HTTP clients copy the argument's value into an `Mcp-Param-Warehouse` header, which Amara's load balancer can read without parsing the body.